Two calls failed with `503` while a drone-mapping startup updated the shared package that Claude uses in its engineering Slack channels. One added a plugin and the other granted access to a repository. The history shows nothing for the first call and an entry with no repositories for the second.

The package is a Claude Tag Bundle, and the history is the Activity Feed. After a `503` on a Bundle change, the feed might not match what was stored. A plugin request might record no event, and a repository request can record an event whose list of repository changes is empty.

Neither result tells the developer whether the change landed. With the Claude Tag API (beta, Claude Enterprise organizations only), she reads the Bundle's plugin list and its repository lists to see the stored state.